Finished answers, text-only replies and refused turns share one outcome in a hand-written Python streaming loop for the Claude API: no tool runs and the loop exits normally. Checking only for an empty list of tool calls would miss a hazard, since a turn that is refused can leave behind a `tool_use` block interrupted mid-input, and running it is never acceptable. The exit test therefore names stop reasons as well, with `tool_uses` holding the response's `tool_use` blocks:

```python
if response.stop_reason in ("end_turn", "refusal") or not tool_uses:
    break
```

The two stop reasons listed are `end_turn` and `refusal`.